**Where on disk is the MCP Inspector's secrets file?**

That depends on two variables. When the MCP Inspector uses its file secret store, the path comes from `MCP_INSPECTOR_SECRET_FILE`. If you have not set that, the default is `secrets.json` inside `MCP_STORAGE_DIR` (the storage directory) when that variable is set, and `~/.mcp-inspector/secrets.json` otherwise.

To choose both the file store and its location:

```bash
MCP_INSPECTOR_SECRET_STORE=file \
MCP_INSPECTOR_SECRET_FILE=/data/inspector/secrets.json \
mcp-inspector --web
```

The path belongs to the file store, not to the `keyring` or `memory` stores. All clients read these secret store variables: web, CLI, TUI and `mcpdo`.